# The life cycle of one summary request

In background compaction, also called async compaction, an application asks the Messages API to summarize a conversation and keeps chatting on the full history while the summary is written. The feature is in beta on select models, and requests opt in with the `compact-2026-09-04` beta header. Beta headers give access to experimental features and new model capabilities before they become part of the standard API. An application that uses the feature moves through three phases.

**Idle.** No compaction request is open. Once the conversation passes the application's size threshold, it records how many messages the history holds and sends the compaction request.

**Pending.** The summary is being built. New turns are appended, earlier messages are left unedited, and no second compaction request is started. The turns that arrive in this phase are *kept turns*: they stay in the history after the summary block. If the application sends thinking blocks back on a model with preserved thinking, the thinking in those turns is valid only while the conditions for kept thinking hold.

**Resolved.** The response has arrived, and its `stop_reason` decides what happens next.

| `stop_reason` | Effect on the history |
| --- | --- |
| `"compaction"` | The messages that were sent are replaced by the returned message, and later turns stay after it |
| Any other value | No summary was produced, so the history is left as it was |

This check is the same one that the ordinary compaction loop, which waits for the response, performs. Moving the request into the background does not alter it.

Both rows return the application to idle. After a response without a block, nothing is pending, so a new compaction request may start. After a successful swap, send the swapped history on the first request that follows the block's arrival, so that thinking produced in the meantime stays valid.